Narrowing down a gallery view or performance complaint in a Zoom Meeting SDK Web app starts with three pieces of information. Does the browser report `crossOriginIsolated === true`? Is the app delivered over HTTPS? And which view is in use, Component View (npm) or Client View (CDN)? These questions make up the "What to Ask" list in "Web: SharedArrayBuffer and Gallery View", a reference in the partner-built Zoom plugin for Claude in the anthropics/knowledge-work-plugins repository.